`encrypted_content` and `signature` are optional fields on the `compaction` block of the Claude beta Messages API, the content block that summarizes previous context. The first holds opaque metadata from prior compaction, and the second is the block's signature as returned. Each is a string or null, and each is to be sent back verbatim, exactly as the response delivered it.

```json
{
  "type": "compaction",
  "content": "SUMMARY_AS_RETURNED",
  "encrypted_content": "ENCRYPTED_CONTENT_AS_RETURNED",
  "signature": "SIGNATURE_AS_RETURNED"
}
```